Hannah, a release manager, is preparing upgrade notes for a team whose Unreal app embeds Zoom meetings. She opens the change history file in the downloaded package, follows the link inside, and lands on a page about Windows. She wonders whether she downloaded the wrong thing.

This oddity has been noted before. The Unreal "Versioning and Compatibility" reference in the partner-built Zoom plugin for Claude recorded that the `CHANGELOG.md` in the Zoom Meeting SDK Unreal package pointed to a Windows changelog URL, and it labeled this a "packaging inconsistency." The note reflects the state of the file when the reference was written, and the package it observed was `zoom-meeting-sdk-unreal-engine-6.1.5-full`, version `v6.1.5.43366`.

So the Windows link alone does not show that Hannah has the wrong download. She can check the package name and version string, and state in her notes that the linked changelog is the Windows one.